A night-shift nurse rarely has the energy to open a budgeting app, but she texts all day and wonders whether she could sort out her money the same way. Rocket Money's newest product, Rowan, is built for that channel. Rocket Money is a personal finance app that tracks spending, cancels subscriptions, negotiates bills, and automates savings. Rowan is a financial assistant running on Claude models that sits on top of that app, and users reach it by text message. She would type a question in plain language, and Rowan would go and do the work. If she later preferred to use it inside the app, Aaron Dignan, Rocket Money's VP of Product & AI, told Anthropic in a Q&A that an in-app version was coming soon.